# Mock interview: credentials and permissions on Claude Platform on AWS

Claude Platform on AWS is operated by Anthropic and reached through an AWS account. These practice questions cover how it handles identity.

**Interviewer:** A client library expects OAuth. Will it work?

**Candidate:** Not today. The platform doesn't currently support OAuth authentication, so the client has to use SigV4 or an API key.

**Interviewer:** A colleague runs a worker for a self-hosted Claude Managed Agents environment and generates an environment key in the Claude Console. Is that enough?

**Candidate:** No. The Claude Platform on AWS endpoint doesn't work with those keys. The worker needs AWS IAM credentials (SigV4) or an API key generated in the AWS Console.

**Interviewer:** How would you take a contractor off one workspace?

**Candidate:** There is no add-user or remove-user operation for individual workspaces. I'd edit the AWS IAM policy that references the workspace ARN, which looks like this:

```text
arn:aws:aws-external-anthropic:us-west-2:123456789012:workspace/wrkspc_01AbCdEf23GhIj
```

**Interviewer:** And off the organization entirely? Would you call the Admin API?

**Candidate:** I'd use AWS IAM again. Parts of the Admin API aren't currently available on this platform, and organization membership is managed in IAM instead.

**Interviewer:** Product wants our app to support signing in with Claude.

**Candidate:** That feature is in beta and isn't currently offered on Claude Platform on AWS. The app has to be created in an organization on the first-party Claude API. I'd also tell them that two other betas, linked billing and workload authorization grants, are unavailable on the AWS platform.